Before shipping a research assistant, Jonas reviews the example code he copied and notices that each refresh of the conversation summary has Claude rewrite the entire text, even when only a few details changed. He asks whether that is the recommended design.

It is a demonstration choice. In the Claude Cookbook recipe "Session memory compaction" (Anthropic Python SDK, `claude-sonnet-4-6`), the instant compaction class `InstantCompactingChatSession` keeps a summary of the conversation called session memory. Its `_update_session_memory` method regenerates that summary in full each time, with a request ending:

```text
Return the entire session memory with updates to reflect new messages.
```

The method's docstring says that full regeneration is there for demo purposes and that, in practice, a developer may want to update through a file edit instead. The demo also stores the summary in the `session_memory` attribute, whereas production code would write it to a `session_memory.md` file. Jonas can adopt both changes in his own app.